It's the afternoon before a board meeting, and Grant, a finance director, has a polished chart that Claude Cowork built from his quarterly board decks and FRED economic data. It looks right, and he is tempted to paste it into the presentation and go home.

The chart needs a quick spot check first, in two parts. Grant opens one of the original board decks and confirms that the revenue figure Claude extracted matches what is on the slide. Then he checks that the FRED values, such as GDP growth and inflation, line up with the quarters he asked for, in his case Q1 through Q4 2025. Both checks happen before the chart goes into his deck, so a mismatch gets fixed at his desk instead of corrected in the meeting.